**Troubleshooting: null and empty values in Claude Science settings updates**

*Symptom.* A report built on the Compliance API feed (`GET /v1/compliance/activities`) prints "cleared" for every Claude Science entry whose `current_value` is null or `[]`. Admins say the label does not tell them what now applies to members.

*Cause.* Entries in the `updates` array of a `ClaudeOrganizationSettingsUpdated` activity give null and the empty list different meanings depending on `type`.

*Fix.* Label each type by its own rule.

| Update `type` | Null | Empty list |
|---|---|---|
| `claude_science_network_allowlist_changed` | No list is saved, so Claude Science's built-in allowlist applies | A list with no domains on it is saved |
| `claude_science_modal_workspace_allowlist_changed` | Any Modal workspace is allowed | Any Modal workspace is allowed |
| `claude_science_package_mirror_conda_channel_changed` | No conda channel mirror is set | Not applicable, since the value is a string |
| `claude_science_package_mirror_pip_index_changed` | No pip index mirror is set | Not applicable, since the value is a string |

The first two rows cause most of the confusion, because both are allowlists for the standalone Claude Science desktop app. On the network allowlist, a null `current_value` shows that this change reset the list, and a null `previous_value` shows that a list was never saved or had since been reset. Neither equals a saved list with zero domains. On the Modal cloud compute workspace allowlist, the array holds the workspace names that members can connect to, and an empty array lifts the restriction just as null does.

When the two mirror types are not null, they hold the HTTPS URL of the organization's conda channel mirror or Python (pip) package index mirror.